# Timeline of a Live Transcription Session in the Zoom Meeting SDK for Windows

The captions example in the Zoom plugin (anthropics/knowledge-work-plugins) handles live transcription, the SDK's automatic speech-to-text feature, in three stages. Every stage works through `g_captionController`, a pointer to the `IClosedCaptionController` interface.

**Stage 1: register a listener.** The app creates the object that will receive caption events. The example's `ClosedCaptionControllerEventListener` accepts two lambdas, one for transcription text with its speaker and one for manually typed captions with their sender. The listener is handed to `SetEvent`, and the returned `SDKError` must equal `SDKERR_SUCCESS` for initialization to finish.

```cpp
g_captionListener = new ClosedCaptionControllerEventListener(
    // Transcription callback
    [](const std::wstring& text, unsigned int speakerId) {
        std::wcout << L"Speaker " << speakerId << L": " << text << std::endl;
    },
    // Caption callback
    [](const std::wstring& text, unsigned int senderId) {
        std::wcout << L"Caption: " << text << std::endl;
    }
);

SDKError err = g_captionController->SetEvent(g_captionListener);
```

**Stage 2: start and configure.** To run transcription with translation, the example makes four calls in a fixed sequence and tests each result against `SDKERR_SUCCESS`:

1. `StartLiveTranscription()`
2. `SetMeetingSpokenLanguage(0)`
3. `SetTranslationLanguage(1)`
4. `EnableReceiveSpokenLanguageContent(true)`

The service is started first, and the three language settings come after it.

**Stage 3: stop.** A single call, `StopLiveTranscription()`, ends the session. The example prints its confirmation only when the call returns `SDKERR_SUCCESS`.

```cpp
void stopLiveTranscription() {
    if (!g_captionController) return;
    
    SDKError err = g_captionController->StopLiveTranscription();
    if (err == SDKERR_SUCCESS) {
        std::cout << "Live transcription stopped" << std::endl;
    }
}
```